`oci://us-docker.pkg.dev/anthropic-public-registry/charts/tunnel` is the Helm chart that puts the tunnel stack (the tunnel client and the proxy) of a Claude Enterprise MCP tunnel on Kubernetes. Rendering, reviewing and installing it by Anthropic's steps yields a reference deployment. Anthropic offers that result as a starting point, and the organization that deploys it is responsible for adapting it to its own security requirements.